**Comparison: IP and AI Governance in the Eight-Category Launch Review Framework**

Generative features appear in two categories of the framework used by the launch-review skill of Anthropic's Product Counsel plugin (product-legal): IP, the fourth, and AI governance, the eighth. The two ask different things.

| | IP | AI governance |
|---|---|---|
| Key question | Is there any third-party code, content, or potentially infringing output? | Is AI used in any form, is the use case in the registry, is an AI impact assessment done, and have vendor AI terms been reviewed? |
| What is checked | New open-source dependencies; third-party content such as stock images, fonts and datasets; features that could output infringing content, such as AI generation or publicly displayed user uploads | Third-party models, internally built models, AI-powered vendor features, automated scoring or classification, generative content, recommendations, predictions |
| Skipped when | There are no new dependencies, no content generation and no user uploads | No AI component is detected |

The common findings differ as well. Under IP, they are a copyleft license in a new dependency, unclear training data provenance, and user-generated content that lacks a notice-and-takedown process. Under AI governance, they are a use case absent from the AI registry, vendor AI terms that permit training on inputs, and automated decision-making without a human-in-the-loop design where one may be required.

Both categories call for research before a verdict. For IP, that means the specific license, since some copyleft licenses create obligations inconsistent with a proprietary product, and the applicable safe-harbor regime when user content has no takedown process. For AI, it means the governance regimes for the affected users' jurisdictions and the use case type, because these rules are evolving and vary substantially by region and sector.